Nadia coaches runners and has commissioned a chat assistant that answers exercise questions with material found online. She wants those answers grounded in research and not in whatever a random blog says about stretching, and she asks her freelancer how to arrange that.

The assistant uses Claude's built-in web search tool through the Claude API, and that tool's `allowed_domains` field restricts searches to chosen domains. It is particularly useful when reliable, authoritative sources are wanted. For medical or exercise advice, restricting to a domain like PubMed's (nih.gov) yields evidence-based information. The freelancer updates the Python schema:

```python
web_search_schema = {
    "type": "web_search_20250305",
    "name": "web_search",
    "max_uses": 5,
    "allowed_domains": ["nih.gov"]
}
```

The Web Search tool must be enabled for the organization beforehand at https://platform.claude.com/settings/capabilities.